**Running a computer toolset driver with `client.beta.messages.tool_runner`**

`client.beta.messages.tool_runner` in the Claude Python SDK accepts a driver for the beta computer toolset in its `tools` list and runs the loop. Open the driver as a context manager, then iterate over the runner. `MyDesktop` is your `BetaAbstractComputerToolset20260801` subclass, `display` wraps the desktop, and `ask_user` asks a person. If the subclass overrides `close()`, it calls `super().close()` first, so no call is still using the desktop when it closes.

```python
from anthropic import Anthropic

client = Anthropic()
with MyDesktop(
    display,
    confirm=lambda context: ask_user(f'Allow the "{context.member}" tool?'),
) as desktop:
    runner = client.beta.messages.tool_runner(
        model="claude-opus-5-6",
        max_tokens=1024,
        tools=[desktop],
        messages=[
            {"role": "user", "content": "Open the calculator and compute 17 * 23."}
        ],
    )
    for message in runner:
        print(message)
```